Price alone identifies three current Claude models that share a 1M context, a 128K max output and a `medium` default effort. At $4 input and $20 output per million tokens, with always-on adaptive thinking and knowledge reliable through October 2026, the model is Claude Opus 5.6. Half that price, $2 and $10, with the same thinking mode and cutoff, points to Claude Sonnet 5.6. A rate beginning at $0.10 for input and $0.50 for output, paired with adaptive thinking and a June 2026 knowledge cutoff, belongs to Claude Haiku 5.5.